Cowork in the cloud and other remote sessions have transcripts with no default retention period in the Compliance API, which serves session data to Claude Enterprise organizations. They can be deleted along with something else, though. A cloud session that Claude started from a chat goes when the chat goes, and that includes a chat deleted by the organization's custom conversation retention period. Sessions started by a scheduled task's runs are deleted when the task is deleted.